Data loss is a real outcome of a long bucket outage in the Enterprise Frontier Safeguards (EFS) beta. Retries to the customer-owned Amazon S3 bucket run only for a limited period, and Claude Platform customers have roughly 72 hours from the time of sending before unrecovered Sealed Safety Data is deleted. Customers of Claude Platform on AWS might have less, which makes an immediate report to the Anthropic account team important. No second location catches the data, because Anthropic doesn't redirect it to Anthropic-managed storage.